**Two lists that overlap: account-level types and copied types in the Compliance API Activity Feed**

Authentication events in the Activity Feed appear on two separate lists. Account-level activities belong to a member's account and are recorded only for members on a domain that the parent organization has verified. Copied activities are duplicated from the parent organization's record to linked organizations. A type can be on either list or on both.

| Type | Account-level? | Copied to |
| --- | --- | --- |
| `magic_link_login_succeeded` | Yes | The member's organizations |
| `social_login_succeeded` | Yes | The member's organizations |
| `user_logged_out` | Yes | The member's organizations |
| `account_deleted` | Yes | Not copied |
| `sso_login_succeeded` | No | The member's organizations |
| `sso_login_failed` | No | Organizations of the member with that email address |
| `magic_link_login_failed` | No | Organizations of the member with that email address |

No `sso_login_*` type is account-level.

A key for one linked organization does not return account-level records. It gets the sign-in and sign-out copies, each with an `id` of its own and with the receiving organization in `organization_id`. Because `account_deleted` is account-level and is not copied, such a key does not show it.

Older account-level rows need care. The feed could record them for members on unverified domains until about 17:00 UTC on November 13, 2026, and it keeps those records. They carry `0.0.0.0` as the `ip_address` and `UNKNOWN` as the `user_agent`. For the personal-settings type `claude_user_settings_updated`, each `previous_value` and `current_value` is `null`. Verifying the member's domain brings back most of these details.